Rafael handles IT for a growing construction company. He wants employees to reach Claude with their existing corporate login, accounts to follow the company directory without manual invitations, and a record of admin changes. The Claude Enterprise plan fits, because its features include SSO, SCIM, audit logs, custom retention and dedicated support.

SSO (single sign-on) covers the corporate login. Claude Enterprise supports SAML 2.0 and OIDC, and SSO can't be configured until the company's domain is verified. SCIM (System for Cross-domain Identity Management) syncs users automatically from the identity provider and is the recommended provisioning method. Audit logs track user activity, conversation events and admin changes. Custom retention lets Rafael configure retention windows from 30 days to indefinite. His first steps are to verify the domain, test SSO with a small pilot group, and then enforce it.